`anthropic::json_schema::transform()` is the Rust SDK function that moves constraints the Claude API does not support into field descriptions, and a developer calls it on a JSON schema before sending the request. It is one case of schema transformation by the Claude SDKs for structured outputs, the stable feature that makes Claude's response follow a schema passed in `output_config.format`. The structured outputs SDK helpers cover this subject in general: how the SDKs transform schemas, and which options the Java, PHP and Ruby SDKs offer.